**Reaching colleagues who aren't on the company's git host**

Some people in a company use Claude Code but have no account on GitHub, GitLab or another git host, so a private plugin repository is out of their reach. A marketplace owner has three options for them. On a Team or Enterprise plan, the marketplace can be distributed through claude.ai organization settings, which leaves users' git credentials out of the process. The plugins directory can be pre-populated, as when seeding containers and CI. Alternatively, the marketplace's entries can use sources that require no git account, such as `archive`.